**Finding the ID for a group with no override yet**

*Chicken-and-egg problem: I want to add a workspace's first custom limit on a Claude model group, but that group isn't in the workspace's rate limit list, so I have no ID to update.*

The group is missing because the Rate Limits API's workspace list endpoint shows only overrides by default. Repeat the request with `include_inherited=true`, and it returns the groups you can set limits for, including those the workspace doesn't override yet. Each entry has the `rate_limit_id` that the update request needs. With the Python SDK and an Admin API key:

```python
import anthropic

client = anthropic.Anthropic()

for entry in client.organization.workspaces.rate_limits.list(
    "wrkspc_01JwQvzr7rXLA5AGx3HKfFUJ",
    include_inherited=True,
):
    print(entry.rate_limit_id, entry.group.type, entry.models)
```

Use the printed models to spot your group.